If an edit to a prompt, skill or seed memory does not appear in an ongoing chat in the "Ship Your First Managed Agent" workshop, the reason is that a running session holds on to what it began with; a new session is needed. The edit itself is picked up when the dashboard reruns or `check.py` runs. At that point prompt edits yield a new agent version, skill folder edits a new skill version, and edits under `memory-seed/` a freshly seeded store. The workshop's CLAUDE.md describes this behaviour under "Optional changes".